A week of tuning a sports-league scheduling bot built on the Claude API leaves its developer with an awkward result. The modified version looks slightly quicker, but repeated timings of either version bounce around by more than the gap between them. Her manager expects a recommendation.

The claude-api skill's `/claude-api latency-optimize` workflow, whose aim is a shorter time per completed task, treats this as a reportable outcome. When the difference is inside the noise, meaning the ordinary variation between timings, the correct conclusion is "can't tell". If the investigation finds nothing worth changing, the correct conclusion is "no changes recommended". Both count as results.

Her report should mark the modified version "can't tell" and avoid presenting the small gap as a speedup. Should none of the other ideas show a measured drop in the wait with quality held, it can close with "no changes recommended".